**Q: Our webinar series wrapped up last month and my manager wants to know whether it was worth the effort. Can Claude get data out of Livestorm for sessions that are already over?**

It can, through the Livestorm plugin in the Claude marketplace. The plugin's listing says you can pull three kinds of data from sessions that already ran: attendance, chat and contact data. Two purposes are given for this, measuring event impact and feeding the data into your workflows. A sample prompt on the listing is close to your situation: "Pull attendance and registration numbers for last month's events so I can calculate the show-up rate". The listed tools include livestorm_list_chat_messages and livestorm_list_event_people.